`generated_files` is only one of two arrays where a Claude Compliance API assistant message can list files from Claude. It holds what the assistant created through tool use during the conversation, such as PDFs, spreadsheets or slide decks. The other is `files`, which on an assistant message can include files that Claude gave the user from a session in the cloud. Both arrays come from Get chat messages, available to Claude Enterprise organizations, and either can be `null`.